**Q: One skill, several cloud providers. A separate reference file for each provider is the recommended layout, yes?**

Yes. For a skill that supports multiple domains or frameworks, the skill-creator skill in Anthropic's `anthropics/claude-plugins-official` repository recommends organizing by variant. The purpose of the layout is that Claude reads only the reference file relevant to the task.

Its illustrative example is a skill directory named `cloud-deploy/`. The main instruction file, `SKILL.md`, holds the workflow and the selection logic. The `references/` folder, meant for docs loaded into context as needed, contains one file per provider: `aws.md`, `gcp.md` and `azure.md`.